Chat in Claude operates turn by turn and is purpose-built for bounded exchanges and quick thinking. It can pull from a user's tools, but the user stitches the steps together. Claude Cowork works differently: it sustains a whole piece of work, pulling from many tools at once, running multi-step plans and returning finished output. Uploading files to Chat can't fully close that gap.